The **Connectors** tab of a Claude plugin, on claude.ai and in Cowork, lists the remote MCP server entry from the plugin's `.mcp.json` file. From that tab the user adds or connects the connector and signs in through the server's OAuth flow. Team and Enterprise plans split the work: an Owner adds the connector for the organization, and members then connect with their own account.